**The webhook `terminated` envelope and later refreshes**

The `terminated` envelope is the signed message that a server POSTs to the callback URL when it ends a webhook subscription in the Model Context Protocol Events extension (SEP-3415, created 2026-10-05):

```json
{"type":"terminated","error":{"code":-32024,"message":"Forbidden","data":{"reason":"Access revoked"}}}
```

Once it is sent, the subscription no longer exists. A refresh that the client makes afterwards with `events/subscribe` therefore counts as a fresh subscribe. If the cause of the termination still applies, that call returns `Forbidden`.